**Am I stuck with my company's design system?**

*In Claude Desktop on 3P, Settings shows one marked "Org default" and another marked "Organization." I'd rather use my own for event decks. Can I delete theirs?*

Deleting isn't possible, but you aren't locked in. Those labels in **Settings > Design systems** mark design systems that your organization provides, and users can neither update nor remove them. **Org default** is on the one your admin listed first.

You can still choose your own default, and you can keep design systems that you added alongside the organization's. When you ask for a design or a slide deck, Claude applies the default or whichever design system you request, so you can ask for yours when you start an event deck.